**I was about to write "HURRY UP" in my agent's prompt. Has Anthropic tested any actual wording for urgency?**

It has. In runs on Claude Opus 5.5 through the Claude API, Anthropic used this sentence: "Time matters here: do not spend time that can be avoided, and the earlier a correct result is obtained, the better."

Put it at the end of the task in the agent's first `user` message, separated by a blank line:

```
Compare three approaches to grid-scale energy storage.

Time matters here: do not spend time that can be avoided, and the earlier a correct result is obtained, the better.
```

The sentence was paired with an elapsed-time clock such as `[elapsed 252s]`, added before every request. The measured results describe both changes together, and they include some loss of score.